A long web search turn on the Claude Messages API may come back before it is finished, because the API can pause it. The application picks the work up by sending the paused assistant message back in another request, with no edits to it. Requests that enable the Resumable Messages beta use a resumption token for this instead. The signal to watch for in the response is the following value:

```json
"stop_reason": "pause_turn"
```